**Q: Is there any data in the API response that tells me whether my thinking budget on Claude Haiku 4.5 is oversized?**

Yes. Look at `usage.output_tokens_details.thinking_tokens` in the Messages API response, which reports how many tokens the model spent thinking.

The field matters because of how extended thinking works. In this deprecated mode you send `thinking.type: "enabled"` with a `budget_tokens` value, and that value is a target. Claude Haiku 4.5 can stop well short of it, so the budget alone doesn't tell you what was used.

Record the field next to the budget across a sample of real requests. If you allow 12,000 tokens and the reported figures sit far below that, try a smaller budget (1,024 is the minimum) and check that the answers hold up.